`WorkspaceRole` is the type of the `workspace_role` field on the Claude API's `WorkspaceMember` object, where it gives the role of the Workspace Member. It has five possible values: `"workspace_admin"`, `"workspace_billing"`, `"workspace_developer"`, `"workspace_restricted_developer"` and `"workspace_user"`. The list includes `workspace_billing`, although the Create Workspace Member endpoint does not allow that role in its request body when it adds a user to a Workspace.